**Just started with Claude Sonnet 5.5 and I'd like it to answer straight away instead of reasoning first. What do I pass?**

Set `thinking.type` to `"between_tools"` in your Messages API request. Claude Sonnet 5.5 accepts that value only at `high` effort or lower. With the Python SDK:

```python
client = anthropic.Anthropic()

response = client.messages.create(
    model="claude-sonnet-5-5",
    max_tokens=1024,
    thinking={"type": "between_tools"},
    messages=[{"role": "user", "content": "Name the language of this text: Guten Morgen."}],
)
```

Claude Sonnet 5.5 then skips up-front thinking. Progress updates still arrive as thinking blocks, so code that loops over tool calls should expect them. A request with no tools returns only text.